The skill version endpoints of the Claude API are four in number: Create Skill Version, List Skill Versions, Get Skill Version and Delete Skill Version. They are spread over two paths, two endpoints on each.

```
POST   /v1/skills/{skill_id}/versions
GET    /v1/skills/{skill_id}/versions
GET    /v1/skills/{skill_id}/versions/{version}
DELETE /v1/skills/{skill_id}/versions/{version}
```

Create and list use the shorter path, which takes only `skill_id`. Get and delete use the longer path, which adds `version`.